Session, token, and estimated-cost counts can be reported to Anthropic by the apps of an organization's Claude Desktop users in third-party (3P) mode. The reports leave out the content of prompts, responses, and files. Reporting of these counts starts when the organization turns on the feature, which is available to organizations managed from the Enterprise Admin Console (Organization settings on claude.ai). The feature is named usage analytics.